**Our gateway sometimes sends a turn to a non-Claude model, and refusals fall back to another model. What history do I send Claude afterward?**

The whole conversation. A router, a fallback after a refusal and a server-side fallback can each change models without your code doing so, and another provider's model can take a turn as well. On Claude models with preserved thinking, such as Claude Opus 5.6 and Claude Sonnet 5.6, keep sending the full history, and the Claude API drops any thinking block that the current model can't use. One special case exists: a turn that holds a `fallback` block has its own rule about which blocks to leave out, so look up that rule before resending such a turn.